**`model` in the Claude Tag API**

The `model` setting is the default model for new and running sessions. It accepts a model ID or a model line, such as `opus`, that the organization can use with Claude Tag, with a maximum of 128 characters.

```json
{"settings": {"model": "opus"}}
```

Among the Slack channel, its workspace and the organization's Slack defaults, the nearest level's value applies. With no level setting it, `model` is `null`, which means the product's default model. The Claude Tag API is in beta for Claude Enterprise organizations only.